A SharePoint administrator at a publishing house knows a Word manuscript is labeled, and she has listed that label for blocking. Claude still reads the file, and the log on the test device shows no label for it at all.

She's using the `sensitivityLabels` list on the local Microsoft 365 connector in Claude Desktop, which checks files from version 2.37337.1. The relevant entry is the `read_sensitivity_labels_observed` line in the connector's log, `mcp-server-office365-builtin.log`, found in Claude Desktop's logs directory. She compares its `observedLabelIds` with her list.

One known cause of Claude reading such content is that Microsoft reported no label for the item. When a file shows no label, her next step is on the Microsoft side: check that Microsoft Purview sensitivity labels are enabled for SharePoint and OneDrive files.